Registering a public certificate authority (CA) certificate for an MCP tunnel through the Claude Admin API means sending a POST request to `/v1/organizations/tunnels/{tunnel_id}/certificates`, the operation titled Create Tunnel Certificate. Anyone relying on it should plan a move, because this beta route carries a deprecation notice and is due for removal once a migration window ends. `/v1/tunnels` on the Claude API supersedes it.